An engineer on a knitting-pattern converter is eager to switch on several speed tweaks together and see what happens, but the budget for measuring this Claude API workload can't cover the whole plan.

Combinations, meaning sets of changes switched on together, come last in an underfunded latency search. With the final re-run's money already held back, the rest is spent in this order:

1. The single-request, log and count routes, caching first.
2. The quick first pass over the model configurations (combinations of model, effort and thinking).
3. The first full pass on the eval for the configurations still in.
4. Their later passes.
5. Changes measured alone on the eval, by expected saving.
6. The combinations.

The engineer stops wherever the money runs out, which may be before the stacked tweaks get tested.